A founder is building software to sell to investment firms and must pick an AI provider. She knows these buyers are cautious and wants to hear how a comparable company explained its own decision.

BlueFlame AI, a small North American company serving lean investment teams, selected Claude specifically to meet the stringent requirements of financial institutions, according to Anthropic's BlueFlame case study. CTO Ed Chu gave the reasoning in two statements. On the buyers, he said, "Financial institutions have very low risk tolerance." On the provider, he said, "From a trust and security perspective, Anthropic was clearly ahead of the competition." The comparison is Chu's own assessment on behalf of BlueFlame. The case study also names consistency, reliability and Claude's vision capabilities as factors that mattered to the company.